Before a release, the team behind a parking-garage payment app wants an AI reviewer to look over the login code. Their Java program has already created the reviewer and started a run, yet nothing in it says what the task is.

In Claude Managed Agents that run is a session, and a task reaches it as a user message event. Using the Java SDK's beta API, the text goes into a `BetaManagedAgentsUserMessageEventParams` through `.addTextContent(...)`, that event goes into an `EventSendParams` builder through `.addEvent(...)`, and the result is sent with the session ID. The session's event stream must be open first, because it only delivers events that occur after it opens.

```java
try (var stream = client.beta().sessions().events().streamStreaming(session.id())) {
    client.beta().sessions().events().send(session.id(), EventSendParams.builder()
        .addEvent(BetaManagedAgentsUserMessageEventParams.builder()
            .addTextContent("Review the auth module")
            .build())
        .build());
    // read events from stream here
}
```